An owner who prefers Word, markdown, Notion or Canva can receive the monthly close in that form, though the workbook stays xlsx and the summary stays PDF. Notion delivery goes to a named destination and never overwrites; Canva delivery creates a fresh dated Canva Doc on every run and converts tables into lists. When the Notion or Canva connector is missing, the owner gets the default HTML visual artifact along with an explanation that the missing connection is the reason. Anthropic's Small Business plugin sets these rules in its month-end-prep skill.